Every developer in a pilot group reports the same thing: they sign in with their claude.ai accounts, and Claude Code quits as it starts. The release coordinator who pushed out the new settings suspects she skipped a step.

She had deployed `settings-hipaa.json` from the HIPAA settings example in the anthropics/claude-code repository, and the first item on its pre-deployment list explains the symptom. The key `forceLoginOrgUUID` ships with a placeholder value, which must be replaced with the organization's ID. Until the value matches, Claude Code exits at startup for every claude.ai sign-in.

The key is one of four through which Claude Code (local mode) refuses, among other things, sign-ins to other organizations. To fix the pilot, the coordinator looks up her organization ID, puts it in `forceLoginOrgUUID` in place of the placeholder, and redeploys the file as `managed-settings.json`.